**Q: We run Sentry and PagerDuty. Am I right that for claude-tag-oncall, Sentry helps trace failures while PagerDuty supplies shift and repeat-alert history?**

That matches what the claude-tag-oncall README describes. Error tracking, with Sentry as the named example, unlocks new issues first seen in the time window, the top regressions per service, and stack traces for following one failing request. Paging and incident tools (PagerDuty, Opsgenie, incident.io) unlock who is oncall and the exact shift window. They also show whether an alert is a repeat and how its past occurrences resolved, and they supply page counts and ack/resolve times for the rotation handoff. Neither connection is required before the plugin can be used.